An independent consultant, Priya, is scripting her paperwork in Python and can't decide how much to spell out when she asks Claude for a document. Anthropic's `pdf` skill, a beta Claude Skills feature for producing PDF files through the Claude API, takes either a short or a long request. The Claude Cookbook notebook "Introduction to Claude Skills" (October 2025, default model `claude-sonnet-4-6`) shows a one-line version:

```python
prompt = "Create a professional invoice PDF for $500 consulting services"
```

It also shows a detailed prompt for a receipt that lists the company name, date, receipt number, customer, three items ($50.00, $75.00 and $25.00), a $150.00 subtotal, 8% tax of $12.00 and a $162.00 total. That prompt ends with "Use simple, clean formatting with clear sections." The receipt example is intentionally kept simple to ensure clean formatting. Priya can use one line for a quick document and list the content when particular figures must appear.